**Allowed egress hosts entries that the terminal ignores**

The **Allowed egress hosts** list in the Enterprise Admin Console (**Desktop 3P > Capabilities**) normally sandboxes Claude Code's Bash commands on macOS, Linux, and WSL2, but some contents have no effect in the terminal. A list containing a `*` entry is one case. **Package managers**, **Public web pages (web fetch)**, and other entries that are objects are ignored as well. When the list holds nothing else, the sandbox isn't turned on, and Bash commands can reach every host.